**Operation actuals file**

An operation actuals file, as the data-consolidate skill in Claude for Manufacturing defines it, must carry a production work order, an operation sequence, a work center, hours booked and a quantity completed. The hours may be split into setup and run or given as one lumped figure. Part number, closed date and unit of measure usually appear as well. A file with a work order and hours but no operation sequence is a different thing, a work order cost file, which is to be named as such and not loaded into `operation_actuals`.